`--only` divides the ecosystem test projects of the Anthropic SDK for TypeScript into two groups. `--only node` keeps the projects that set `perNodeVersion` in their `project.json`, and `--only non-node` keeps the others. The groups never overlap, and together they cover every project.

```sh
pnpm test:ecosystem --only node
```

CI uses this split in `.github/workflows/ecosystem-tests.yml`, which has one `--only node` job per Node major and one `--only non-node` job.